Explicit human approval comes after review and before submission when a staged StoreConnect change is published, and a live verification closes the sequence. One staged change is handled per run, while deployment planning and cache rules come from loading the `storeconnect-sync-deploy` skill. In the Claude marketplace plugin StoreConnect Agent Skills, this sequence belongs to the `/sc-publish` command.